A small accounting firm's internal assistant has a system prompt stuffed with full procedures for invoices, contracts and PDF forms, and every chat carries all of it, even a one-line question. Agent Skills fit this problem. A Skill is a directory of instructions and optional resources for Claude, and at startup only a short snippet per equipped Skill, its name and description, is appended to the agent's core system prompt. For a custom PDF Skill the snippet could read:

`pdf-processing - Extract text and tables from PDF files, fill forms, merge documents. Use when working with PDF files or when the user mentions PDFs, forms, or document extraction.`

The developer moves each procedure into the body of its own Skill's `SKILL.md` file and writes a description covering what the Skill does and when to use it. Startup cost is then about 100 tokens per Skill.